"Restrict organization creation" is a setting in a Claude organization's Identity and access settings. When enabled, it prevents people who aren't yet provisioned from accidentally creating free personal accounts, and blocked people see a clear error instead. It is the preventive step after a Google Workspace SSO/SCIM email mismatch on Enterprise plans and Console organizations using SCIM provisioning. Free personal Claude accounts that people inadvertently created before the restriction was in place, called rogue free accounts, are removed by contacting Claude's Support team.